**OffDeal timeline: the technical track and the business track**

Anthropic's case study of OffDeal, an AI-native investment bank that helps founder-led businesses sell their companies, records milestones along two tracks. Each track is listed in its own order.

**Technical track**

1. *Before the Claude Agent SDK.* Each workstream, such as building seller lists or buyer lists, ran on its own dedicated agentic workflow.
2. *The switch.* OffDeal moved to the Claude Agent SDK, a collection of tools for building agents on top of Claude Code. CEO and founder Ori Eldarov said: "Just switching to the SDK moved our score on that eval from 25% to 60%. That's a massive climb just from switching a few lines of code." The eval is OffDeal's internal benchmark, which scores the accuracy of its agent, Archie, on complex, multi-part M&A queries over real production data.
3. *After the switch.* Improvements to MCP design and prompting pushed the score to 85%.

**Business track**

1. *First year.* Eight deals closed, with a total transaction value of $91M. Two bankers made up the team, and a single deal in this market typically takes 9 to 12 months.
2. *2026.* The average deal size at OffDeal climbed from $11M to over $20M.
3. *Planned at the time of the case study.* OffDeal intended to go beyond its focus on sell-side M&A, the work of advising companies that are being sold. It planned to add buy-side advisory, capital raises and debt origination as it worked toward becoming a full-service investment bank.